An owner of several apartment buildings hears that her management company now gets software help with its replies to tenants. She wants to know who makes that software and what sits underneath it.

If the company runs on AppFolio, Anthropic's customer case study has the answer. AppFolio is a medium-sized software company in North America that serves the real estate industry. Its platform has an embedded generative AI solution called Realm-X, and across Realm-X AppFolio uses Claude in Amazon Bedrock for AI-assisted responses and task automation.

According to the case study, this helps AppFolio's property management customers save time on routine communication. It also says they maintain secure and professional service for the over eight million residents they serve.